**Deploying a corrected tunnel value in Claude Enterprise MCP tunnels**

The deployment stage of a domain or ID correction for a Claude Enterprise MCP tunnel has two paths, and the install's server certificate decides between them. One path covers an install that uses your own server certificate. The other covers an install whose server certificate is issued by the tunnel's setup component. Follow only the path that matches, and finish by testing the tunnel with a tool call. A research preview tunnel can use this procedure only on release 3.0.0 or later.